**Q: I manage a team where new hires take forever to get productive. Did Claude actually help Palo Alto Networks with that problem?**

According to the Claude Platform case study on Palo Alto Networks, it did. Using Claude on Google Cloud, the company cut onboarding time for new developers from months to weeks. Two related benefits are listed for newcomers. They could understand complex codebases without extensive support from senior developers, and they could contribute to production code faster. The case study puts the contrast this way: new developers used to need months to fully understand and contribute to complex codebases, and with Claude they can contribute meaningfully within weeks.